**Checklist before shipping a limit on Claude API tasks**

Use this list for any limit on tokens, calls or seconds in an application or agent loop built on the Claude API.

- **The unit fits the problem.** Long replies point to tokens. A risk of loops that never finish points to calls. A person waiting for the result points to seconds.
- **The kind of limit is named.** A stop is applied by the code or the API and stays invisible to the model. A signal is a count shown to the model for pacing, and no component enforces it. Write down which one the change adds.
- **The value clears healthy tasks.** The limit sits above what normally completing tasks consume.
- **Recorded tasks were counted first.** Two numbers are on file: how many past tasks the limit would have ended, and how many of those had been answered correctly.
- **The eval was run.** The scored task set has to confirm the result, for a different reason with each kind. A signal presses the model to finish, which can reduce quality. A stop that triggers forfeits that task's answer.
- **The target model's handling of signals was checked.** This item applies to anything the model sees, such as a last-call message (notice that the next call is the final one) or an elapsed-time display. Such text comes from the harness, the application code around the model. Some Claude models treat harness text found within a tool result, or immediately following one, as a possible prompt injection, that is, as planted instructions. Look up the behavior of the specific model before adding the signal.